Printing the whole response object and copying out the verdict by eye worked for a wedding-planning forum's first ten test comments. Now the developer needs Claude's moderation decision as a Python dictionary.

The prompt already asks Claude for only a JSON object, without markdown formatting or code fences. Anthropic's Python content moderation examples parse that verdict in two steps. `response.content` holds content blocks, each with a `type`, so the code picks the first block whose type is `"text"` and loads its `text` with `json.loads`.

```python
import json

response = client.messages.create(
    model="claude-haiku-4-5-20251001",
    max_tokens=200,
    messages=[{"role": "user", "content": assessment_prompt}],
)

text_block = next(block for block in response.content if block.type == "text")
assessment = json.loads(text_block.text)
```

After that, `assessment` is an ordinary dictionary. The forum's code can read a field such as `assessment["violation"]` to decide whether to hide the comment.